**@-mention file search in the Claude Code VS Code extension**

@-mention file search, used in the Claude Code VS Code extension to find a file to mention in the chat, became faster in large workspaces with Claude Code 2.1.327 (November 17, 2026). The speed-up applies when `rg` is on the `PATH`. The release also changed the results: they began ranking much as they do in the terminal, with less tolerance for typos.